**Clarity and directness in the earnings-analysis skill**

The writing style checklist of the earnings-analysis skill, in Anthropic's anthropics/financial-services repository, says an earnings update should lead with numbers, preferring "Revenue grew 15% to $1.2B" to "Strong revenue". It asks for "vs." in place of "versus" and for direct, concise writing throughout. The report should focus on what is new instead of rehashing company basics, and it should avoid vague language such as "strong performance" without quantification.